**Q: What is StackBlitz ultimately aiming for with Bolt? Replacing the engineer handoff?**

The handoff remains, but StackBlitz wants what gets handed over to be usable. Founding Engineer Dominic Elm said in Anthropic's case study that the idea is for Bolt to generate "a prototype that is not just a throwaway." He continued: "You can take it and hand it to an engineer and they can ship that code almost as-is to production and just connect the business logic to the components."

Elm put the wider aim this way: "The goal is to get PMs and designers actually integrated into the development lifecycle and able to contribute to production code." StackBlitz was focused on broader adoption among companies shipping production code through Bolt.